At the end of a campaign, Mei-Lin, an account manager at a small ad agency, has to hand a client copies of the finished banners and videos. The files live in Cloudinary, and she wants to know whether its connector for Claude offers any way to get media back out, either one file or a bundle. The Cloudinary connector's listing in the Claude marketplace includes three tools in this area:

```
download-asset
download-asset-backup
generate-archive
```

By name, `download-asset` downloads an asset, `download-asset-backup` downloads an asset's backup, and `generate-archive` produces an archive. For the handover Mei-Lin would look at `download-asset` and `generate-archive`, while `download-asset-backup` is the separate entry for backups.